An IT administrator suspects that the building's secure web gateway is stopping several staff from getting online results in Claude Desktop. Chat works for them, but **Web Search** won't connect. The network team asks for evidence before changing a rule.

The evidence is in each affected user's `main.log`, the Claude Desktop log file. It records every failed attempt to connect, including any block page that the network returned.

Claude Desktop reaches web search on the agency's Claude for Government host over HTTPS, and a firewall or gateway that filters by application can block that connection as Model Context Protocol (MCP) traffic. The administrator asks the network team to allow this traffic to the Claude for Government host for the affected users. Once that is done, each user selects **Connect** next to **Web Search** under **Plugins > Connectors** (**Customize > Connectors** on earlier versions), or restarts the app.